Abandonment of 8% instead of 35%, and forms finished in 8 minutes rather than 15, a 47% time saving, are two of the gains claimed for guiding customers through forms with Zoom co-browsing. The same list adds a 75% reduction in submission errors and a CSAT (customer satisfaction) score of 4.7/5. These figures are the claims of the Zoom plugin's Form Completion Assistant use case, found in anthropics/knowledge-work-plugins.